After a trivia night ends, the quiz app's host taps "Clear event", and the backend drops the database row for that evening's question sheet. The developer later notices that the PDF he uploaded to Claude is still there, because forgetting an ID locally does nothing to the stored copy.

A file in Claude's Files API stays stored until it is deleted or until its optional expiry arrives. The question sheets were uploaded without an expiry, so removing them takes an explicit call. In the Claude API TypeScript SDK that call is `client.files.delete`, which receives the file's ID:

```typescript
await client.files.delete("file_011CNha8iCJcU1wXNR6q4V8w");
```

He adds it to the "Clear event" handler just before the row is dropped, while the ID is still at hand. Deleting is free. The method works with no beta header on SDK 0.119.0 or later, outside Amazon Bedrock and Google Vertex AI, where the Files API is unavailable.